# How to Merge With a User's Hiring Document in job-post-builder

This procedure comes from the job-post-builder skill in Anthropic's Small Business plugin. It describes what Claude is told to do when drafting a job post, interview guide or offer letter. A "reference file" here is the skill's own file for the phase being worked on.

**First, check what Phase 2 found.** If no existing document turned up, skip the merge. Build from scratch, with the phase's reference file serving as the full template, and ask no merge question, since there is nothing to merge with.

**If a document was found, run the four-step merge:**

1. Map the sections of the existing document against the matching reference file.
2. Identify what the reference file has that the user's version does not.
3. Surface the gaps in **one** question before any writing begins.
4. Add the missing components **only** if the user confirms.

**Then write in the user's format.** The draft should mirror the user's section names, the order of those sections and the tone. Boilerplate, meaning text the user has already established and reuses, is mirrored as well. The skill names five kinds:

- the company description
- the benefits blurb
- how-to-apply language
- signature blocks
- legal clauses

One prohibition sits over the whole procedure: "Never silently expand their format." A component that appears in the reference file but not in the user's document enters the draft through the question and the user's confirmation, and by no other route.